**Can someone show a complete adaptive thinking call in Python, and list the effort levels?**

Here is one using the Anthropic Python SDK and Claude Opus 5.6:

```python
import anthropic

client = anthropic.Anthropic()

response = client.messages.create(
    model="claude-opus-5-6",
    max_tokens=16000,
    thinking={"type": "adaptive", "display": "summarized"},
    output_config={"effort": "high"},
    messages=[{"role": "user", "content": "What is 27 * 453?"}]
)
```

`"type": "adaptive"` selects adaptive thinking, which uses no fixed token budget. `"display": "summarized"` opts in to readable thinking text, since Claude Opus 5.6 returns it empty by default. Effort, which controls thinking depth on this model, goes inside `output_config` rather than inside `thinking`. Its five values are `low`, `medium`, `high`, `xhigh` and `max`.